Lucia's provisioning script invites users and creates workspaces without trouble, using the `sk-ant-admin01-...` key she made under Settings → Admin keys in Claude Console. When it tries to create a non-human identity for her CI jobs, the request is refused.

The credential is the problem. The Admin API's service account endpoints accept only an OAuth token with the `org:admin` scope, and they reject an Admin API key. As an organization admin, Lucia logs in with the `ant` CLI:

```
ant auth login --profile admin --scope org:admin
```

The login opens a browser, asks her to pick the organization, and stores a refreshable token under `~/.config/anthropic/`. She then builds the Python SDK client (`anthropic>=1.1.0`) from that profile:

```python
client = anthropic.Anthropic(profile="admin")
```

Calls under `client.beta.organization.service_accounts` now carry the credential they require.